`bash` and `text_editor` are client tools in the Claude API whose schemas come from Anthropic. A client tool is one whose operations the developer's application carries out. The category also contains user-defined tools, for which the developer writes the schema. An Anthropic-defined schema doesn't shift execution to Anthropic: when Claude calls `bash` or `text_editor`, the developer's code still runs the operation and sends back a `tool_result`.